**Is Resumable Messages only for the big Opus models?**

*A coworker told me that pausing and resuming a Claude response is an Opus thing. Our router also sends traffic to Haiku and Sonnet, so I'd like to know before I build an allowlist.*

Your coworker is mistaken. The Resumable Messages beta (header `resumption-2026-10-08`) covers five model families, and these fourteen IDs belong on your allowlist:

- **Haiku:** `claude-haiku-5-5`
- **Sonnet:** `claude-sonnet-5-6`, `claude-sonnet-5-5`, `claude-sonnet-5`
- **Opus:** `claude-opus-5-6`, `claude-opus-5-5`, `claude-opus-5`, `claude-opus-4-8`
- **Fable:** `claude-fable-5-2`, `claude-fable-5-1`, `claude-fable-5`
- **Mythos:** `claude-mythos-5-2`, `claude-mythos-5-1`, `claude-mythos-5`

Match on the full ID rather than the family name. Among Haiku models, only `claude-haiku-5-5` is on the supported list, and `claude-opus-4-8` is the single entry from before the 5 series.